A seed catalog company's developer spends ten minutes hunting for a "background" flag to add to the tool that builds the spring catalog file. The build is slow, and staff want to keep chatting with the agent during it.

There's nothing to add to the tool. In Claude Managed Agents (beta, header `managed-agents-2026-04-01`), async tools let a custom tool run in the background, and they need no change to a tool's definition. This Python definition works as it stands:

```python
{
    "type": "custom",
    "name": "build_catalog",
    "description": "Build the catalog file for a season",
    "input_schema": {
        "type": "object",
        "properties": {"season": {"type": "string", "description": "Season name"}},
        "required": ["season"],
    },
}
```

It keeps the same `type`, `name`, `description` and `input_schema`. Async tools are turned on elsewhere, at the moment the session for the agent is created.